"Is this meant for people like us?" asks the operations director of a law firm as she reviews add-ons for Claude. Her lawyers research cases, follow ongoing matters, and dislike tools that sit apart from their daily routine.

The marketplace listing for the Bloomberg Law plugin answers by naming its audience. It says the plugin is "Built for legal teams that need reliable docket research, case monitoring, and workflow integration powered by Bloomberg Law." She can compare her firm's needs with those three stated purposes: docket research, case monitoring, and workflow integration. The word "reliable" is the listing's own. The plugin serves these purposes by connecting Claude to Bloomberg Law MCP and its federal and state court dockets.